**Three misconceptions about thinking in Claude Managed Agents**

Developers who know the `thinking` request field from the Claude Messages API often bring assumptions to Claude Managed Agents that don't hold there.

*"I pick the thinking type when I define the agent."* No such choice exists. The Messages API has types such as `"adaptive"`, `"disabled"` and `"enabled"`, but an agent in Managed Agents lacks a `thinking` field altogether, and the product sets the configuration. An agent on Claude Sonnet 5.5, for instance, gets adaptive thinking, which leaves it to Claude whether to think and how much. An agent on a Claude 4.5 model, such as Claude Haiku 4.5, gets extended thinking, where Claude thinks against a token budget.

*"If my Claude Haiku 4.5 agent has a thinking budget, I can tune it."* The budget exists, but it isn't yours to set. For Claude 4.5 models, Managed Agents supplies one fixed amount, and a developer can neither enlarge nor shrink it. The `budget_tokens` field that accompanies the deprecated `"enabled"` type on the Messages API lives inside `thinking`, which an agent doesn't have.

*"Logging `agent.thinking` events will give me a record of the reasoning."* The name suggests content, yet the event is only a sign of progress in a session. Because no thinking text travels with it, a log of these events can't be read to learn what Claude considered. An application can still put the event to work, for example by animating an activity indicator while the user waits for a reply.